**Q: I want to sort my `/tabular-review` results by confidence score so I can check the weakest cells first. The corporate-legal plugin gives a score per cell, doesn't it?**

It doesn't. The `/tabular-review` skill in Anthropic's claude-for-legal repository deliberately produces no confidence scores, and its stated view is that "A 0.73 is not information." Confidence is signaled in two other ways. One is the cell's state: `unclear` when something is there but can't be classified confidently, and `needs_review` when a human has to make the call. The other is the verbatim quote attached to the cell. If the quote doesn't support the value, the skill says to flag it.